**Design note: updating model choices in a batch cost sheet**

Our cost sheet for Claude's Message Batches API still names four retired models. This note records where they remain available and how their listed batch rates compare with newer versions. MTok means million tokens.

**Opus rows.** Claude Opus 4 is retired everywhere but Claude Models on Google Cloud (Google managed). Claude Opus 4.1 is retired too, with exceptions for that same Google managed platform and for Bedrock. Each is listed at $7.50 / MTok for batch input and $37.50 / MTok for batch output. Claude Opus 4.5, 4.6, 4.7, 4.8 and Opus 5 cost one third of that, at $2.50 / MTok input and $12.50 / MTok output. Claude Opus 5.5 and Opus 5.6 go lower, to $2 / MTok input and $10 / MTok output. A batch with 4 million input tokens and 1 million output tokens would be $67.50 at the Opus 4.1 rate, $22.50 on Opus 4.8 and $18 on Opus 5.6.

**Sonnet rows.** Claude Sonnet 4 survives retirement only on Claude Models on Google Cloud (Google managed), and Claude Sonnet 4.5 only on Amazon Bedrock (bedrock-runtime). Their listed rates are $1.50 / MTok input and $7.50 / MTok output. Claude Sonnet 4.6 has exactly those rates, so switching to it leaves the per-token price unchanged. Claude Sonnet 5, Sonnet 5.5 and Sonnet 5.6 are cheaper at $1 / MTok input and $5 / MTok output. The same workload of 4 million and 1 million tokens would be $13.50 on Sonnet 4.6 and $9 on Sonnet 5.6.

**Decision.** The sheet will use `claude-opus-5-6` and `claude-sonnet-5-6` as its baseline rows.